The `.claude/agents/` directory holds the Markdown files that define Claude Code subagents, the scoped helpers that run inside a session with their own context window. Each definition gives a name, a description of when to use the subagent, and the tools it may touch. Checking these definitions into Git lets the whole team share them.